Attaching raw JSON to Claude API request parameters in Go has three prerequisites. The Anthropic Go SDK must be at v1.20.0 or later. The file must import `github.com/anthropics/anthropic-sdk-go/v2/packages/param`. And the call must receive the bytes before the struct, with the struct passed by pointer. With the JSON in `b` and an `anthropic.MessageNewParams` in `params`, those conditions come together in one line that uses `param.SetJSON`:

```go
param.SetJSON(b, &params)
```